**The Verification Portal is offering to link our organization to another one. I assume I can try it and unlink later?**

You can't undo a link yourself, so stop and ask your Anthropic account team before continuing. That prompt is one of the situations in which a platform should talk to the account team before accepting the Platform Zero Data Retention terms.

Two others concern whether you need the terms at all. If your company accepted zero data retention (ZDR) terms earlier, or if it has only non-promptable offerings, the Platform Zero Data Retention terms might not be needed. The account team is the place to ask in those cases as well.